The Zoom Apps SDK security guide is a file in the partner-built Zoom plugin for Claude, kept in the anthropics/knowledge-work-plugins GitHub repository at `partner-built/zoom-plugin/skills/zoom-apps-sdk/concepts/security.md`. It states that Zoom Apps must meet security requirements before they can be approved for the Zoom Marketplace. Its overview names four areas: required HTTP headers, Content Security Policy (CSP) configuration, cookie security and token storage.